A platform engineer named Tomasz has been asked to let his team's AI agent manage their Render services. Before agreeing, he wants to know whether he has to run a server himself, what address the agent talks to, and how it signs in.

Render hosts the server itself. Render's official MCP server, which appears in the Claude marketplace as the Render connector and gives AI apps and agents natural-language control over Render infrastructure, is available at this address:

```
https://mcp.render.com/mcp
```

There are two ways to authenticate. The connection can be made over OAuth, or it can use a Render API key. Tomasz therefore has nothing to host, and his remaining decision is which of the two sign-in methods the agent will use.